**Q: I thought Managed Agents screens each tool call out of the box. Is that right, or do I have to turn something on?**

You have to turn it on. Per-call screening in Claude Managed Agents is the `auto` permission policy, and neither the prebuilt agent toolset (default `always_allow`) nor MCP toolsets (default `always_ask`) start with it. Once `auto` is set, the server evaluates every call by looking at the tool, its input and the session content so far. It then runs the call, denies it, or pauses for your approval. `auto` is the recommended policy for the agent toolset:

```json
{
  "type": "agent_toolset_20260401",
  "default_config": { "enabled": true, "permission_policy": { "type": "auto" } }
}
```